**Q: TypeScript for the delayed-key fallback in an MCP App supersession election? And where does it go in the file?**

With `@modelcontextprotocol/ext-apps`, the `toolresult` listener resolves a promise when the server's `createdAt` is finite, and the widget races that promise against a 1000 ms timeout after `connect()`:

```ts
type CartResult = { items?: string[]; createdAt?: number; seq?: number };

let resolveServerKey!: (k: { orderKey: number; seq?: number }) => void;
const serverKeyReady = new Promise<{ orderKey: number; seq?: number }>(
  (r) => (resolveServerKey = r),
);

app.addEventListener("toolresult", (params) => {
  const sc = params.structuredContent as CartResult | undefined;
  if (sc?.items) items = sc.items;
  if (sc && Number.isFinite(sc.createdAt)) {
    resolveServerKey({ orderKey: sc.createdAt!, seq: sc.seq });
  }
});

function announce() {
  channel.postMessage({ type: "hello", instanceId, orderKey, seq });
  channel.postMessage({ type: "born", instanceId, orderKey, seq });
}

const serverKey = await Promise.race([
  serverKeyReady,
  new Promise<null>((r) => setTimeout(() => r(null), 1000)),
]);
orderKey = serverKey?.orderKey ?? Date.now();
seq = serverKey?.seq;
keyFinalized = true;
announce();
```

Here `app` is your `App` instance and `channel` is the `BroadcastChannel` that widget copies use to elect the newest one. This listener replaces the basic one that announces directly. Place the race after the `announce()` definition, so that `channel` is initialized before `announce()` runs.